**`SDKControlReloadSkillsResponse`**

`SDKControlReloadSkillsResponse` is what `reloadSkills()` returns in the TypeScript Agent SDK. It has one field, `skills`, which lists the skills available once the reload has finished. Each item is a `SlashCommand`, the same shape in which `supportedCommands()` describes commands, so code written for that method's entries can read these too.

```typescript
type SDKControlReloadSkillsResponse = {
  skills: SlashCommand[];
};
```